**Q: I'm brand new to this and keep seeing "vault" in the Claude API endpoints, like `/v1/vaults/...`. What's actually inside a vault, and who uses it?**

A vault holds credentials. In the Claude API it is the place where you keep credentials so that agents can use them while their sessions are running. The object that represents a vault is named `BetaManagedAgentsVault`, and in JSON it carries `"type": "vault"`.

You will meet this object as the return value of the beta Archive a Vault endpoint, `POST /v1/vaults/{vault_id}/archive`, whose example requests send the header `anthropic-beta: managed-agents-2026-04-01`. In the example response, the vault has the ID `vlt_011CZkZDLs7fYzm1hXNPeRjv` and the display name "Example vault".